Events from all meetings in a Zoom account, handled on a server and authenticated with an OAuth access token, come from webhooks or WebSockets. When only the meeting that a user has joined matters, the code runs in the browser, and the credential is an SDK signature in JWT form, the mechanism is different. The guide "Retrieve Meeting Details and Subscribe to Events" in the partner-built Zoom plugin (anthropics/knowledge-work-plugins) draws this contrast, and the second description is that of Zoom Meeting SDK events.